"Is it frozen?" a developer at a pet-grooming booking service asks his colleague. He is connecting the company's AWS account to Claude, and the screen has looked identical for two minutes. He is tempted to refresh it.

Nothing is wrong. Sign-up for Claude Platform on AWS takes a few minutes, and while AWS provisions the account the page shows a static **Sign-up in progress** banner with no progress bar. He should stay on the page until it redirects him.

Two more harmless oddities may follow. During sign-in, a "Not found" message might appear briefly during the redirect, and he can dismiss it. Later, after the booking service makes its first API call, the Usage page in the Claude Console may show no data at first, because usage data can take a few minutes to appear there.